**Five thinking blocks, and the third is rejected**

Take a Claude Opus 5.6 conversation holding five thinking blocks, where a 400 names the third as bound to a different conversation. Cleaning up by hand means removing the third, fourth and fifth before a single retry. If the history also includes a `role: "system"` message, or two consecutive messages share a role, the first and second must go too. This is the stripping remedy for the Claude API's history-editing check, which rejects thinking blocks after the system prompt, tool list or earlier messages change.